**Found a mistake in an old `history.md` entry for one of my matters in the Litigation Counsel Plugin. What's the right way to fix it?**

Leave the old entry untouched and add a new one. The `matters/_README.md` of the Litigation Counsel Plugin (`litigation-legal` in anthropics/claude-for-legal) says a wrong past history entry should not be edited. You append a fresh entry to `history.md`, the matter's event log, that references the mistaken entry and corrects it. The README gives its reason in one line: "The record of the correction is as important as the correction itself." The log then shows both what was first recorded and how it was later fixed.